**Questions and answers about alphaXiv for Claude**

*Which papers does alphaXiv cover?*
Its Claude marketplace listing says that alphaXiv's retrieval tools reach across the arXiv corpus, which the listing describes as millions of papers. The listing's tagline refers to these as arXiv pre-prints, meaning papers that are circulated ahead of formal publication.

*Does alphaXiv only search, or does it also give access to the text?*
It does both. The tagline of the listing reads "Fast search and full-text access over arXiv pre-prints."

*Which search methods are offered?*
The listing names two: keyword search and embedding search. Keyword search looks for matching terms, while embedding search compares numerical representations of text to find similar meaning. The listing describes this retrieval as fast.

*What is alphaXiv meant for?*
The listing presents it as a way to give an agent context on the latest research papers.

*What are the tools called?*
There are six. Two have names that end in "search": `embedding_similarity_search` and `full_text_papers_search`. A third, `agentic_paper_retrieval`, ends in "retrieval". The remaining three are `get_paper_content`, `answer_pdf_queries` and `read_files_from_github`.

*Where is alphaXiv found, and how is it added?*
The listing sits at claude.com/marketplace/plugins/alphaxiv in the Claude marketplace. It carries an "Add to Claude" link, which opens in a new tab.